**Performance comparison in skill testing**

Performance comparison, one of the testing areas in Anthropic's Complete Guide to Building Skills for Claude, aims to prove that a skill improves results versus a baseline without the skill. It uses the metrics from the guide's Define Success Criteria step. The guide offers an illustration of what a comparison might look like:

```
Without skill:
- User provides instructions each time
- 15 back-and-forth messages
- 3 failed API calls requiring retry
- 12,000 tokens consumed

With skill:
- Automatic workflow execution
- 2 clarifying questions only
- 0 failed API calls
- 6,000 tokens consumed
```